**Troubleshooting: the agent chooses the wrong custom tool or misses what it returned**

*Situation.* An agent in Claude Managed Agents (beta) runs on `claude-opus-5-6` with many custom tools, which are tools that the developer defines and executes. Requests succeed, but the agent's tool choices are poor. Check four possible causes, starting with the one that matters most.

**Thin descriptions.** Description detail is by far the biggest factor in tool performance. Write three to four sentences per tool, and more for a complex one. Say what the tool does, when it applies and when it doesn't, what every parameter means and changes, and which caveats or limitations matter. More context makes Claude better at determining when and how to use a tool.

**Too many similar tools.** Separate `create_pr`, `review_pr` and `merge_pr` tools give Claude three close candidates. Merge related operations into one tool that takes an `action` parameter. A smaller set of more capable tools lowers selection ambiguity and is easier to navigate.

**Names that hide the target.** When tools touch different services or resources, a bare name such as `query` doesn't say what it operates on. Put the resource first: `db_query`, `storage_read`. Selection then stays unambiguous while the library grows.

**Oversized results.** A bloated response wastes context and makes the important part harder for Claude to extract. Cut each response to the fields that Claude needs for its next step. Identify objects with semantic, stable values such as slugs or UUIDs, not opaque internal references.